# Interview questions on compaction availability, with strong answers

These questions concern compaction on Claude Platform, which summarizes older conversation content. In the Messages API, threshold compaction (beta) is requested with a `compact_20260112` edit.

**Which platform supports compaction on the most models?**

The Claude API. Its list includes Claude Mythos 5.2, Mythos 5.1 and Mythos 5, and no other platform lists Claude Mythos Preview. On the Claude API, Mythos Preview appears for both the Messages API and Managed Agents.

**A colleague says, "Mythos compaction works on AWS." What would you ask next?**

I would ask which Mythos version and which AWS offering. Amazon Bedrock lists Claude Mythos 5.1 and Mythos 5. Amazon Bedrock (bedrock-runtime) lists Mythos 5.2 and Mythos 5.1, so Mythos 5.1 is the only version common to both. Claude Platform on AWS has no Mythos model on its compaction list. Outside AWS, Claude Models on Google Cloud (Anthropic managed) lists Mythos 5.2, 5.1 and 5.

**Can a Messages API application on Claude Haiku 4.5 add the `compact_20260112` edit?**

That model is absent from the Messages API list on every platform. Claude Haiku 4.5 gets compaction through Managed Agents alone. An application that wants a Haiku model with Messages API threshold compaction should use Claude Haiku 5.5.

**Describe the data handling status of threshold compaction.**

The feature, which is in beta on select models, qualifies for zero data retention, subject to restrictions for Covered Models. It is not eligible under HIPAA. The summaries produced server-side are returned in the API response and round-tripped through it statelessly.